**Timing a late result around a paused response**

An async tool call can finish while a server tool or MCP connector call is still unfinished in the Claude Messages API. Sending its late result immediately won't be rejected, yet Claude might read the result as part of the other tool's output, mention that to the user, and wait. The safer sequence is to return the response with no `user` message following it, then deliver the late result after a response that isn't paused. This applies when `stop_reason` is `pause_turn`.